**Which Excel versions work with Claude for Excel? I'm on an older MacBook.**

Three environments are supported:

- Excel on the web
- Excel on Windows with a Microsoft 365 subscription, build 16.0.13127.20296 or later
- Excel on Mac, version 16.46 or later, build 21011600 or later

Your MacBook has one more requirement to meet. On a Mac, Claude for Excel also needs macOS 13.3 or later, so a recent enough Excel build isn't sufficient by itself. If your machine runs an earlier macOS version, use Excel on the web in a current browser instead of the desktop app.